A developer at an advertising agency is writing a nightly job that stamps each claude.ai project with a department from the agency's HR system. The agency is on Claude Enterprise, but nobody has yet defined "department" as a category there, and he is unsure where to start.

The feature he needs is project tags (beta, Claude Enterprise), and the work is split between a person and a system. First, a tag key has to exist. A tag key is the category that reports group by, such as `cost_code` or `team`. An organization owner creates it on the tags page, https://claude.ai/admin-settings/tags, under **Organization settings** in claude.ai, where a tag key is called a tag. With the key in place, the organization's own system sets each project's value through the Admin API. The developer should ask an owner to create the key before he runs his job.